**How do I tell Claude to fix one specific spot in my artifact without describing where it is in words?**

Leave a comment on that spot. In the artifact, which is the page Claude built beside your conversation, click Comment, click the place you mean, and write your request. Keep Send to Claude checked when you post it. That route is for changing one part of the page. When the change affects the whole artifact, ask in the conversation instead, for example: "Group the priorities by owner instead of by day." So the choice depends on scope: the conversation for something that applies across the artifact, and a comment for a single part of it.